A graduate student named Tomas has been pasting his access keys straight into notebook cells and then deleting them before he shows the notebook to his lab. The March 2024 Claude Cookbook tutorial on building a RAG chatbot with Claude and MongoDB keeps credentials out of the code by reading them from Google Colab secrets through `userdata`, imported from `google.colab`. Tomas stores three named secrets: `HF_TOKEN` for the Hugging Face token, `VOYAGE_API_KEY` for VoyageAI embeddings, and `MONGO_URI` for the MongoDB cluster.

```python
from google.colab import userdata

hf_token = userdata.get("HF_TOKEN")
combined_df = download_and_combine_parquet_files(parquet_files, hf_token)
```

Here `parquet_files` is the list of dataset URLs, and `download_and_combine_parquet_files` is the tutorial's own Python function that downloads those files and merges them into one pandas DataFrame. The other two secrets are read the same way, with `userdata.get("VOYAGE_API_KEY")` and `userdata.get("MONGO_URI")`.